Delete Bundle Credential, a beta endpoint in the Claude API's organization Claude Tag API, can be called with curl. `$BUNDLE_ID` holds the Bundle's identifier (prefix `capp_`), `$CREDENTIAL_ID` holds the credential's identifier (prefix `apc_`), and the API key travels as a Bearer token. The deletion cannot be undone.

```bash
curl https://api.anthropic.com/v1/organizations/claude_tag/bundles/$BUNDLE_ID/credentials/$CREDENTIAL_ID \
    -X DELETE \
    -H 'anthropic-version: 2026-10-21' \
    -H 'anthropic-beta: experimental-claude-tag-2026-10-21' \
    -H "Authorization: Bearer $ANTHROPIC_API_KEY"
```